**Still on `computer_20251124` with Claude Opus 4.7. What fixed token overhead does that version carry?**

Two amounts apply to the earlier beta versions of Claude's computer use tool, `computer_20251124` and `computer_20250124`:

- The system prompt grows by 466–499 tokens.
- Each tool definition adds about 735 input tokens, a figure measured with `computer_20250124`.

Neither number carries over to `computer_toolset_20260801`. That toolset has its own overhead of about 4,500 input tokens with default members, which covers both its member definitions and the tool use system prompt, so redo the estimate if you later move to a model that uses it. Screenshots returned in tool results are billed as image input on top of the fixed overhead.